**Q: My ATAC-seq samples had very little input material and the nf-core run shows lots of duplicates. A colleague told me that's expected and that I don't have to strip them out myself. Is she right?**

She is right on both points, going by the troubleshooting reference in the nextflow-development skill of the bio-research plugin, published in Anthropic's knowledge-work-plugins repository. Under "High duplicates" for ATAC-seq, it says that they are normal for low-input samples and that the pipeline removes them by default. The statement about normality is tied to low-input samples, which matches your situation. The one action the reference suggests is to consider deeper sequencing, and it lists no command-line flag for this issue.